# Dry-run validation of a plugin marketplace archive

A plugin marketplace is a directory whose `marketplace.json` file declares a set of plugins, and synchronization is the process that brings those plugins into claude.ai. The Claude Plugins API lets an administrator test that process in advance. The Validate Plugin Marketplace Archive endpoint, `POST /v1/organizations/plugin_marketplaces/validate_archive`, takes a `.zip` of the marketplace directory and checks whether it would synchronize. The marketplace is neither connected nor stored. A companion endpoint, Validate Plugin Marketplace Repository, does the same job for a marketplace kept in a public GitHub repository.

Only Claude Enterprise organizations can use the Plugins API. Claude Platform (Claude Console) organizations cannot, and neither can organizations with HIPAA readiness enabled.

The response is a `PluginMarketplaceValidationReport`, whose `type` is always `plugin_marketplace_validation_report`. It answers three questions: whether `marketplace.json` is well-formed, which plugins a synchronization would skip and why, and which plugins have warnings. Two fields summarize the result. The boolean `valid` is true when `marketplace.json` is well-formed and no plugin would be skipped, and warnings never turn it false. The number `total_plugin_count` gives how many plugins `marketplace.json` declares, or 0 when that file could not be read.

Unreadable content also produces a report. If the uploaded archive cannot be read as a marketplace, the endpoint does not refuse the request, and the report it returns has `valid: false`.

The report is not a stored object, so nothing in it can be retrieved afterwards, and a caller who wants the result later has to save the response. A validation call also records nothing on the Compliance API activity feed.